Amazon Bedrock surfaces a structured-output mismatch differently from the Claude API's usual form. When output from Claude Opus 5.6 or Claude Sonnet 5.6 never matches the JSON schema, Bedrock returns a 400, or an `error` event if the request is streamed, where the usual form is a 200 with `stop_reason: "schema_enforcement_failed"`. The request itself is valid. Throw the output away and follow the handling for that stop reason: run none of its tool calls and resend.